The organizers of a three-day music festival asked an agent to turn stage bookings into a schedule spreadsheet. Their checklist said "schedule feels balanced" and "layout is clean," and each round of review sent the agent off in a different direction.

In Claude Managed Agents (beta), a `user.define_outcome` event carries a rubric, and a separate grader scores every criterion in that rubric independently. Vague criteria produce noisy iterate-grade-revise loops. Each line should be explicit and gradeable, like "CSV has a numeric `price` column" instead of "data looks good." With the Python SDK:

```python
RUBRIC_MD = """
- CSV has `stage`, `artist`, `start_time` and `end_time` columns
- No two rows for the same stage overlap in time
- Every booked artist appears exactly once
"""

client.beta.sessions.events.send(
    session_id=session.id,
    events=[{
        "type": "user.define_outcome",
        "description": "Build the festival schedule as a CSV",
        "rubric": {"type": "text", "content": RUBRIC_MD},
    }],
)
```